Multi-Skill requests on the Claude Messages API, where `container` names more than one Agent Skill, are meant for work that crosses document types or domains. Three pairings fit well: data analysis in Excel with presentation creation in PowerPoint, report generation in Word with export to PDF, and custom domain logic with document generation. A Skill that the task will not use should stay out of the list, because including unused Skills impacts performance.